# Sorting Activity Feed events: a Python routine for an in-house log verifier

Each Access Transparency event read from the Activity Feed falls into one of a few cases when checked against the transparency log (beta). In this sketch, `rebuild_entries` and `root_from_path` are the team's own helpers, `get_proof` returns an audit path and a root hash, and `seen` maps event IDs to saved records.

```python
import hashlib

def check(event, seen, first_run, enrolled, get_proof):
    index = event.get("transparency_log_leaf_index")
    record = seen.get(event["id"])
    if record and record["index"] is not None:
        same = index == record["index"] and record["entry"] in rebuild_entries(event)
        return "ok" if same else "fail: index or leaf bytes changed"
    if index is None:
        if first_run:
            seen[event["id"]] = {"index": None}
            return "pre-log history"
        return "fail: new event without index" if enrolled and not record else "skip"
    path, root = get_proof(index)
    for entry in rebuild_entries(event):
        leaf = hashlib.sha256(b"\x00" + entry).digest()
        if root_from_path(leaf, index, path) == root:
            seen[event["id"]] = {"index": index, "entry": entry}
            return "ok"
    return "fail: not the event the log committed"
```

**Already verified.** The event must return with an unchanged index and unchanged leaf bytes, so a vanished index fails too.

**No index.** Unindexed events on the first run form the pre-log history. During enrollment, a new one later is a failure.

**New and indexed.** Any one rebuilt leaf that reproduces the checkpoint's root hash suffices. The proof response may carry a checkpoint other than the one held, so `get_proof` must put it through origin, signature and consistency checks before returning its root.

The routine only re-checks what it is given. A run limited to recent events says nothing new about older ones, which need their kept copies verified again.